**Giving Claude access to a localhost database or local folder**

A database on localhost, a folder on the hard drive and a desktop application all live on the user's own machine rather than in the cloud. Claude connects to tools like these with a desktop extension instead of a web-based remote connector. Anyone setting this up should plan to work in Claude Desktop or Claude Code, the only two places where the extension is available.